A seasonal campaign has ended, and Omar, a marketing coordinator, no longer wants his agent starting on its own each weekday. He still wants to launch it by hand now and then, so discarding the whole setup would be wasteful.

The `schedule` parameter of the Update Deployment endpoint in Claude Managed Agents (`POST /v1/deployments/{deployment_id}`, beta header `managed-agents-2026-04-01`) handles this. It holds the cron schedule of a deployment, the configured agent instance. Sending null clears it and reverts the deployment to manual-only:

```json
{"schedule": null}
```

When the next campaign starts, Omar can send a new schedule. A schedule in the request is a full replacement for the existing one, so he sends the complete object each time. Leaving `schedule` out of a request preserves whatever is stored.